Getting back to ordinary privileges after an interactive Anthropic Admin API session depends on a note taken at the very start: which `ant` CLI profile was in use before the `org:admin` login. Cleanup runs `unset ANTHROPIC_AUTH_TOKEN` first and then `ant profile activate` with that profile's name. Two starting states need another choice of profile, namely when nothing was active and when `admin` itself was. The asterisk (`*`) in the output of `ant profile list` is what identifies the active profile.